Most entries in a brewery's production-planning agent are routine: reorder malt, schedule a tank cleaning. Now and then two batches compete for the same fermenter, and the inexpensive Claude model running the agent chooses poorly. As a stopgap, the developer forwards those cases to the head brewer's inbox.

A common multimodel pattern on Claude Platform covers this: an executor paired with an advisor. The executor is the model doing the ongoing work. The advisor's role is to receive the hard decisions that the executor escalates to it.

At the brewery, the lower-cost Claude model stays on as executor for the routine planning, and a frontier model such as Claude Opus 5.6 (`claude-opus-5-6`) acts as advisor on fermenter conflicts. Since only the hard calls are escalated, most tokens are still billed at the lower rate, which is the aim of pairing the two models.